The Scheduled Repository Reviewer recipe in the Claude Agent SDK cookbook (anthropics/claude-cookbooks) links one run to the next through resumable sessions. It captures `session_id` from `ResultMessage`, persists that value between invocations, and passes `resume` on the next run. The follow-up run also has an `output_format` schema that requires the reply to echo the previous review's id and finding ids. That requirement turns the resume link into a field you can assert on.